**Q: Our team runs Claude through Amazon Bedrock. I assume everything in Claude Academy's "Introduction to Evals" carries over unchanged?**

Not everything does. The code in "Introduction to Evals" calls the Claude API, and one piece has a platform limit that affects you. The "Evals in production" lesson uses the Batch API, which isn't available on Amazon Bedrock. The same limit applies to Claude Models on Google Cloud (Google managed), where the Batch API isn't available either. On those two platforms, the Batch API part of "Evals in production" will not carry over as shown. For building your own eval, the course lists a Claude Console account, an API key, and real inputs with expected answers.